**Q: What's the order of steps for moving a Node project off the Claude Code SDK and onto the Claude Agent SDK?**

For a TypeScript or JavaScript project, remove the old package first and then install the new one:

```bash
npm uninstall @anthropic-ai/claude-code
npm install @anthropic-ai/claude-agent-sdk
```

After that, change every import from `@anthropic-ai/claude-code` to `@anthropic-ai/claude-agent-sdk`. Next, open `package.json`, and if the old package is still there, replace it with the new one and update the version range. Finish by reviewing the breaking changes from Claude Agent SDK v0.1.0 and adjusting your code where needed. One of them affects TypeScript: the SDK no longer uses Claude Code's system prompt by default.